A public library's reading-recommendation chat runs on Claude Sonnet 5.5 and does not use adaptive thinking. Its developer plans to delete the cleanup function that runs after long conversations are summarized and let the API discard outdated reasoning.

That plan does not work with this configuration. The API option, `prefix_mismatch_behavior: "drop_block"` with the `thinking-binding-controls-2026-08-01` beta header, works on Claude Sonnet 5.5 and Claude Haiku 5.5 only when the request sets `thinking: {"type": "adaptive"}`. Under any other thinking setting on those models, the application removes the old blocks itself.

So after threshold compaction (the Messages API beta that summarizes older context at a token trigger), the Python filter stays for each assistant turn placed after the `compaction` block:

```python
content = [
    block
    for block in message["content"]
    if block.type not in ("thinking", "redacted_thinking")
]
```

A turn that ends up empty should be dropped.